The CA fingerprint is the value that shows which installs of a Claude Enterprise MCP tunnel share a certificate authority (CA). Before you remove one install, print and record it for every install of the tunnel. That includes stopped installs and any that share a cluster or host. On Helm, print it with each install's own name and cluster context. On Docker Compose, use each install's own deployment directory.